In a home-renovation estimator, one tricky question about load-bearing walls prompts the app to make Claude Fable 5.2 think harder. Afterward, simple follow-ups about paint quantities stay slow. The developer had assumed that the boost would apply to one message and then wear off.

The app uses per-message effort, a beta feature (header `mid-conversation-output-config-2026-07-01`) that changes the effort level inside a conversation while keeping the prompt cache. A change made this way holds until another one replaces it. To return to lighter turns, the app must send a second change, for example from `high` back to `medium`.

Per-message effort is offered only on some platforms. If the estimator is also deployed where it's missing, the fallback is to set a new top-level `effort` value on the next request. That approach works, but it can invalidate the cached messages.